**Q: The commerce-agents digest run gives me both prose and structured output. Which should go where, and do the items come with the actual listing data?**

The scheduled-digest README in Anthropic's commerce-agents repository advises delivering the `digest` field to systems and the text to people. Both come from `run_morning_digest.py`, the script that runs one merchant agent turn without an operator, and both are part of the JSON result that `--out FILE` writes.

Items carry the underlying record under one condition. When a tool returned an item's `ref_id` during the turn, that item carries the corresponding listing or change record, through `enrich_digest`. The README ties the record to that condition, so a receiving system can count on it for items whose `ref_id` a tool returned in that turn.